**Q: I've been looking over the Lindo AI integration for Claude before my agency tries it. My impression is that writing a blog post and publishing it are two different tools. Is that so, and what else is there for site content?**

Yes, they are separate. The Lindo AI extension for Claude lists `create_blog` and `publish_blog` as two distinct tools. Three more tools round out its set for websites, pages and blog posts: `create_website`, `create_page` and `list_websites`. These five make up half of the ten tools named in the Claude marketplace listing for Lindo AI, a website builder platform for agencies. The other five concern clients, website assignment, magic login links and credits.